**Q: I heard the inventory-planner skill can put restock reviews on my calendar, and that if I say no it's supposed to drop the subject. True?**

Both parts are true. With Google Calendar connected, the inventory-planner skill in Anthropic's Small Business plugin tells Claude to offer a recurring block for the restock review, weekly or biweekly depending on lead times. The offer is made once, and Claude is told not to ask again if the owner declines. The skill reasons that restocking works far better as a rhythm than as an emergency. An owner who spends twenty minutes on the buy list every Tuesday rarely stocks out, it says, while one who looks only when a customer asks for something already has the problem.